**Q: I assumed OpenTelemetry tracing in the anthropic Python SDK is off until I enable it on the client. Is that right?**

No. An `anthropic.Anthropic()` client created with no tracing arguments reports tracing as enabled when you print `client.open_telemetry`:

```python
{'propagation': True,
 'traces': {'enabled': True,
  'content_mode': 'metadata_only',
  'max_content_bytes': 750000}}
```

Tracing is on, and so is propagation of the `traceparent` header, which carries trace context to the Claude API. The `content_mode` of `metadata_only` keeps prompts and responses off the spans. `ANTHROPIC_OPEN_TELEMETRY*` environment variables are merged into these settings, so check the output in your own environment. If you see no spans, remember that the package depends only on `opentelemetry-api`, which records nothing alone: you need `opentelemetry-sdk`, an exporter and a global tracer provider. The feature is in beta.